**Q: What does `/ip-legal:invention-intake` actually check?**

The `invention-intake` skill in Anthropic's ip-legal plugin (anthropics/claude-for-legal) runs six screens on an invention disclosure:

1. Novelty signals
2. Obviousness flags
3. § 101 eligibility
4. Public disclosure / bar dates
5. Detectability
6. Strategic value

Each screen receives its own verdict, marked ✓, 🟡 or 🔴, along with one line of reasoning. These six checks make up a first-pass screen only. The skill does no prior-art search, so the novelty and obviousness results are signals and flags, and the skill never treats them as a finding that the invention is patentable.